Staff at a hardware wholesaler keep one chat open through a whole shift, and Wen, who runs the deployment, finds the conversation filling with old lookup output. She wants to trim what the model sees without losing her saved history.

The setting `clear_tool_results_above_tokens` in `merchant_agent_runtime`, the merchant agent's Messages API loop in Anthropic's `commerce-agents` repository, does this. When it is set, each call in the turn loop also asks the API to clear old tool results from its own copy of a long conversation, using server-side context editing. Because the clearing happens on the API's copy, the stored `messages` list that Wen's host saves is untouched. The setting applies to turn-loop calls only: the analysis delegate, which runs the `run_analysis` tool in a short conversation, never carries it.